# Self-test: reading usage and editing budgets in Managed Agents

These exercises cover session budgets in Claude Managed Agents (beta, header `managed-agents-2026-04-01`). List cost is a session's consumption at public list rates, and budget amounts are strings in US cents.

**1. A session goes idle with `end_turn`. Is there a `session.usage` event?**
Yes. One is emitted immediately before the session goes idle, regardless of stop reason, in both the events list and the stream. A `budget_reached` idle event always has one just ahead of it.

**2. What does that event hold?**
A cumulative snapshot: token totals, `list_cost`, `active_seconds`, `server_tool_use` request counts, and `budget` if the session has one.

**3. The agent searched and fetched pages. Which counter moves?**
`web_search_requests`, which is priced into list cost per request. `web_fetch_requests` reads `0`, since fetches have no per-request charge and are unmetered.

**4. Two threads are active over the same ten seconds. How does session-level `active_seconds` treat them?**
It counts the overlap once. On the session object, `usage.active_seconds` is the time on which runtime cost is priced, and `usage.list_cost` is the consumed list cost.

**5. A session capped at `"200"` pauses reporting `"204"`. Is `"204"` a safe new cap?**
No. The reported value is rounded and may be slightly under the exact cost. Start from `usage.list_cost`, not the old cap, and go a cent or more higher, such as `"205"`.

**6. How is a session's budget removed outside Python?**

- TypeScript: `budget: null`
- Ruby: `budget: nil`
- C#: `Budget = null`
- Java: `.budget(Optional.empty())`
- Rust: `.budget(Nullable::Null)`
- CLI: `--budget null`
- PHP: `requestOptions: ['extraBodyParams' => ['budget' => null]]`
- Go: `Budget: param.NullStruct[anthropic.BetaManagedAgentsBudgetLimitParam]()`

Each one is final for that session, which cannot be budgeted again.